**I ran Claude Code with `--add-dir` pointing at another folder that has its own CLAUDE.md. I assumed Claude would follow those instructions too, but it doesn't. Bug?**

That's the default behavior. The `--add-dir` flag gives Claude access to directories outside your main working directory, but access and instruction loading are separate. Out of the box, Claude Code doesn't load the CLAUDE.md files found in those added directories.

So a launch like this opens up the folder without bringing its instructions into context:

```bash
claude --add-dir ../shared-config
```

Loading memory files from added directories is opt-in, through the `CLAUDE_CODE_ADDITIONAL_DIRECTORIES_CLAUDE_MD` environment variable. Set it to `1` if you want that directory's CLAUDE.md to load as well.